**Q: Claude Tag used to publish web pages in our project's Slack channel. We added a contractor as a guest and now it won't. Why?**

Check whether the channel is set to **Channel only**. Claude Tag doesn't publish artifacts, the claude.ai-hosted web pages it links in a thread, in a channel with that setting while a Slack guest is in it.

The rule depends on both conditions together: the **Channel only** setting and a Slack guest's presence. If your channel has that setting, adding the contractor as a guest explains the change, and the rule applies for as long as a guest is in the channel.